A Model Context Protocol (MCP) client may care about two kinds of change: a change in which resources a server offers, and an update to one particular resource. In version 2026-07-28, the server's `resources` capability has one optional field for each. Notifications about the list of available resources are advertised with `listChanged`. Resource-specific update notifications, which apply to resources requested through `subscriptions/listen` with the `resourceSubscriptions` filter, are advertised with `subscribe`. A server offering both declares:

```json
{"capabilities": {"resources": {"listChanged": true, "subscribe": true}}}
```